**Showing Claude more of a successful command's output in Claude Code**

A passing test suite or a verbose build can print more than the roughly 30,000 characters that Claude Code's Bash tool passes inline by default, after which Claude gets a file path and a preview. You can raise the inline amount for valid results as high as 128,000 characters with the `bashOutputMaxChars` setting. Failed commands are adjusted through a variable instead, `BASH_MAX_OUTPUT_LENGTH`, which applies outside cloud sessions. Should you configure both, the setting wins over the variable.